**Jumping back to a conversation from last month**

A maintenance supervisor remembers working out a pump inspection checklist with Claude some weeks ago. In today's chat Claude has found that earlier conversation, but he wants to reread the whole exchange himself, and scrolling through old chat titles is slow.

His organization deploys Claude Desktop with its own model provider, and under that condition Claude can link to a user's earlier chats. It works in a chat or a task on his computer.

He asks for a link to the chat that Claude found, for example by writing, "Give me a link to that chat about the pump checklist." He then selects the link, and the earlier chat opens.